**Q: What does "Covered Model" mean for my setup if I adopt Claude Mythos 5.2 or Claude Fable 5.2?**

Both models carry that designation, and both require 30-day data retention, as Claude Fable 5.1 and Claude Mythos 5.1 do. On the Claude API, a request fails if it comes from an organization or workspace that lacks 30-day retention.

The models also aren't available under legacy zero data retention (Legacy ZDR) arrangements, unless Anthropic expressly authorizes it. An organization with a Legacy ZDR arrangement has two paths: contact its Anthropic account team, or configure retention for individual workspaces. Details differ by platform, so check the model-specific data retention requirements for the platform you deploy on.